**Turning a prose policy into auditable moderation decisions**

A team that holds a written content policy and needs verdicts it can audit has three jobs to solve: converting the prose into deterministic JSON rules, reading each piece of content (text and images alike) into typed fields, and deciding the outcome in an engine that makes no model calls. The Claude Cookbook covers that whole build in a Python notebook guide titled "Content policy enforcement with Claude", which came out on August 13, 2026.